A vendor's Verification Portal link, which opens Anthropic's site for applying to programs such as Enterprise Frontier Safeguards (in beta), stays valid for about an hour. That short life shapes the preparation. If the company has more than one Claude organization, it chooses the one that applies before opening the link. Once that choice is made and the company is ready, it asks the vendor for a new link.